**`linked_billing_required` and a profile linked to your own organization**

`403 linked_billing_required` reaches organizations that Anthropic has limited to billing customers in Claude Platform linked billing (beta). Its second cause concerns the user profile that the Claude API request bills. If that profile is linked to the organization that owns your OAuth app, the link works only while the app's status is **Testing**. Outside that status, the request can be refused with this code. Bill a customer's profile instead.